**I measured token counts for our prompt library on Claude Sonnet 4.6. Can I reuse those numbers for newer Claude models?**

Measure again. How many tokens a text produces depends on the model's tokenizer (the component that splits text into tokens), the language and the type of content. Claude 4.7 and later models and Claude Mythos Preview (`claude-mythos-preview`) use a newer tokenizer that produces approximately 30 percent more tokens for the same text than earlier models. A prompt of 10,000 tokens on Claude Sonnet 4.6 would be about 13,000 tokens on a model with the newer tokenizer.

Because 30 percent is an approximation, use Token counting with the ID of the specific model that you plan to call to see how many tokens a request uses on it.